Pasted mode is the case where the owner gives the inbox-manager skill in Anthropic's Small Business plugin an email as pasted text. When handing such an item to another skill, inbox-manager tells Claude to pass the full pasted text exactly as the owner gave it and to say plainly that the attachment is not there. Its example wording:

```
Ferguson bill → ap-processor. I only have the pasted text, not the PDF, so
the line items will have to come from what's below or from the file itself.
```